**Q: We've settled on Claude Opus 4.7 for our computer use agent, but I keep going back and forth on the effort setting. Where should we start, and when would we change it?**

Start with high. Effort controls how much the model thinks before acting, and Anthropic's May 13, 2026 article "Best practices for computer and browser use with Claude" recommended high as the Opus 4.7 default for most use cases, since it allows planning over complex multi-step interactions without significantly increasing token usage.

Move down to low for high-throughput or cost-sensitive work. Anthropic said low uses fewer tokens while giving quality between Claude Opus 4.6's high and max settings. Move up to max for highly challenging one-shot tasks that must be right on the first attempt.